Registering a webhook on Claude Platform on AWS is done with `POST /v1/webhooks`, which AWS IAM authorizes through `aws-external-anthropic:CreateWebhook`. Later calls need other actions with the same prefix. Seeing all webhooks via `GET /v1/webhooks` needs `ListWebhooks`. On `/v1/webhooks/{id}`, a GET needs `GetWebhook`, a POST needs `UpdateWebhook` and a DELETE needs `DeleteWebhook`. Regenerating the signing secret with `POST /v1/webhooks/{id}/regenerate_signing_secret` needs `RotateWebhookSecret`.